To tell which bundled Claude Code version came with a late December 2026 build of Claude Desktop, match the numbers as follows. Claude Code 2.1.354 arrived in v19.56994.0, which reached some computers ahead of the others. Claude Code 2.1.355 came in v19.56994.1 on 2026-12-22, and the notes for that build cover v19.56994.0 as well. Claude Code 2.1.358 was in v20.3155.0 on 2026-12-24, whose changes are described in the entry for v20.3155.1.